The diagnostics reference of the ad-manager skill, part of Anthropic's Small Business plugin, lists "One campaign carrying the account" among the signals that carry real meaning. It says to check what share of an ad account's results comes from the top campaign. A share above 70% means the account is fragile, because one policy flag or audience burnout can take the whole thing down.